**Archiving a Managed Agents deployment**

When you want to archive a deployment (an agent set up to run autonomously) in Claude Managed Agents, which is in beta on the Claude API, you identify it by its unique ID in the URL path and use the HTTP method POST. That ID string fills the `deployment_id` path parameter, and the path ends in `/archive`. The endpoint is called Archive Deployment:

```
POST /v1/deployments/{deployment_id}/archive
```